**Say a plugin pulls its instructions from a URL after it's installed, so the content can be swapped later. Is there a scan category for that?**

Yes: `remote_code_instruction_loader`. The Claude Enterprise Plugins API uses this `content_scan.reason` value, with a `warn` or `fail` assessment, for a plugin that tells Claude to download and run, or follow instructions from, outside content that can change after installation.

Three other values concern code and files:

- `hidden_code_execution`: runs bundled code while telling Claude not to reveal what it does.
- `unanalyzable_binary`: includes a compiled or unreadable program, so the scan could not verify what it does.
- `destructive_persistence`: can delete or corrupt the member's files, or install programs that remain after the plugin.

The `ce-plugins-2026-09-01` beta returns these values hyphenated.